A subtitle-translation tool routes each film to a different model on the Claude API, and its config file needs a flag saying which models can have long sessions summarized automatically.

That flag corresponds to compaction, which swaps older context for a summary. On the Claude API it is in beta for both the Messages API and Managed Agents with these models:

- Claude Opus 5.6, 5.5, 5, 4.8, 4.7 and 4.6
- Claude Sonnet 5.6, 5.5, 5 and 4.6
- Claude Haiku 5.5
- Claude Fable 5.2, 5.1 and 5
- Claude Mythos 5.2, 5.1, 5 and Claude Mythos Preview

Claude Haiku 4.5 is added for Managed Agents alone. Claude Mythos Preview is listed for compaction only on the Claude API. Messages API calls opt in with a `compact_20260112` edit and the `compact-2026-01-12` header; Managed Agents always compacts.